`clientId` and `principalId` are the two values to read from the user-assigned managed identity when an AKS pod uses Entra Workload Identity to call the Claude API. The Client ID goes in the Kubernetes service account annotation and reaches the pod as `AZURE_CLIENT_ID`. The Object (principal) ID shows up as the `oid` claim, which the Anthropic federation rule matches.

```bash
az identity create \
  --resource-group <RESOURCE_GROUP> \
  --name claude-inference-identity \
  --location <LOCATION>

IDENTITY_CLIENT_ID=$(az identity show \
  --resource-group <RESOURCE_GROUP> \
  --name claude-inference-identity \
  --query clientId -o tsv)

IDENTITY_OBJECT_ID=$(az identity show \
  --resource-group <RESOURCE_GROUP> \
  --name claude-inference-identity \
  --query principalId -o tsv)
```